To spare everyone else in a Microsoft tenant (the organization in Microsoft Entra) from permission prompts, a Global Administrator with a Claude account consents on the organization's behalf while connecting. That consent is a checkbox on Microsoft's permissions screen, selected before accepting. To reach it, the administrator visits claude.ai/customize/connectors, picks **Microsoft 365**, uses the connect button (labeled, for example, **Add** or **Connect**), selects **Work or school account** when prompted, and signs in with the administrator account. This approves the Microsoft 365 connector from Claude and also connects the administrator's own account.